A math tutor pastes in a lesson inherited from a colleague, with no publisher named anywhere. One activity resembles a routine from a well-known program, and he wonders whether the adapted plan will label it that way.

Under the `k12-lesson-differentiation` skill in Claude for Teachers, it should not. When a curriculum is not confirmed, meaning it is not detectable from an upload or link and is not explicitly mentioned, a hard rule applies. Claude is told never to name a specific module, unit number, lesson number or proprietary routine name. The rule covers the output documents and chat messages alike, and it holds even if Claude recognizes the routine from training.

The skill instead has Claude describe the instructional move in its own generic terms, such as "a compare-strategies discussion", and not by the routine's trademarked name. The tutor can confirm a curriculum by naming it explicitly.